The `commerce-trust-safety` skill belongs to commerce-builder, a Claude Code plugin in the GitHub repository anthropics/commerce-agents. It lists the rules that the repository's reference shopping and merchant agents enforce in code for third-party content, writes, identity and memory, naming the module behind each one, and adds two rules for adversarial evals. The skill is meant to load when handling untrusted tool results, guarding a write tool, or scoping what an agent remembers. The file `docs/safety.md` lists the same rules, while merchant staging, guardrails, approval and marketplace posture are left to the `commerce-merchant-operations` skill.